**Comparison: medical training and the Frontier Deployed Engineer Residency**

Anthropic says its Frontier Deployed Engineer Residency, part of Claude Frontier Academy, follows the medical model for building expertise. The parallel has three parts.

| | Doctors | Engineers in the Residency |
|---|---|---|
| Teachers | Practicing physicians | Practitioners |
| Practice material | Real cases | Realistic cases |
| Assessment | Before they practice alone | On their work, before they earn the credential |

Practice on a realistic case appears at the start of the program. For the first three days of a 4-day intensive, residents meet in person and build a Claude system for a simulated enterprise, taking it from the first customer request through security review and on to handover.

Assessment happens twice. The fourth day of the intensive is graded, and it uses a new scenario. Residents who pass receive the Claude Resident Engineer badge. The second assessment is a final practical, taken after the 12-week residency, and it leads to the final badge, Claude Frontier Deployed Engineer. Anthropic expects to award that badge for the first time in early 2027.

What the training aims at is specific to software. Anthropic states the goal as agentic systems that change how a business runs, a range that extends from faster, redesigned processes to new products and services.